An office manager at a small architecture firm has just connected the firm's payments account for the first time. She asks how Claude can be sure the commands it expects are actually offered there. The invoice-chase skill in Anthropic's small-business plugin follows Airwallex's own guidance, which is to take tool names from the connected server's tool list rather than assume them.

On first use, the skill tells Claude to confirm that three tools exist by name:

```
list_billing_invoices
retrieve_billing_customer
create_payment_link
```

If the production server names them differently, Claude is told to adapt. The server in question belongs to the production airwallex connector at `mcp.airwallex.com/mcp`, which the plugin declares, as distinct from airwallex-developer, the connector for the sandbox plus docs.